Starting a new integration with Claude Fable 5.2 (`claude-fable-5-2`) means planning for refusals from the first request, because fallbacks on the Claude API are opt-in. The default for such code is a server-side fallback to `claude-opus-4-8`. This is a beta feature, so the request uses the beta messages call and sends the header `server-side-fallback-2026-07-01`. The parameter that names the substitute model is `fallbacks`, shown here with the Anthropic PHP SDK.

```php
$message = $client->beta->messages->create(
    model: 'claude-fable-5-2',
    maxTokens: 16000,
    betas: ['server-side-fallback-2026-07-01'],
    fallbacks: [['model' => 'claude-opus-4-8']],
    messages: [['role' => 'user', 'content' => 'Solve: 27 * 453']],
);
```